**Q: Besides analytics, can I set up alerts or get a price estimate for a rollout with IronFlock through Claude?**

Yes, both are among the capabilities that the IronFlock connector's listing in the Claude marketplace describes. You can configure alarms as well as automated data transformations. You can discover industrial IoT applications and estimate what deploying them would cost. The listing also mentions a further ability: interacting with connected machines through application-specific tools. Its tool list contains names that line up with several of these tasks, including `create_alarm`, `delete_alarm`, `delete_transform` and `estimate_project_cost`. An IronFlock account and API key are required.